**Q: I have a serverless function that needs Claude to do exactly one job and return. Do I have to set up generators and long-lived sessions with the Claude Agent SDK for that?**

You don't. A single-shot call is the fit for a single task, and a serverless function is a typical case. You pass one prompt string to the Agent SDK's `query()` function, Claude answers it, and the call ends.

The generators you have read about belong to streaming input, the mode that keeps a session open so an application can send more messages while it runs. That mode suits conversational applications like chat interfaces, along with cases where you need to attach images or interrupt a response. A function that does one job and returns can use the plain prompt string.